# Two forms of the doc tabs list in Claude Docs, compared

Claude Docs presents the list of a doc's tabs (doc tabs) in two ways: opened from the doc tabs button, or shown beside the text. Most keys match, but opening a doc tab leaves focus in a different place. Return is the Enter key on Windows.

| Question | Opened from the doc tabs button | Shown beside the text |
| --- | --- | --- |
| How do you get there? | Escape from the text, Return on the button, then Tab if focus isn't on a doc tab yet | Tab from the doc's toolbar; the button doesn't open it |
| Down arrow, Up arrow | Next or previous doc tab or heading | Move between rows |
| Home, End | First or last item | First or last row |
| Return or Space on a doc tab | Opens it and moves into it | Opens it, and focus stays in the list |
| Return or Space on a heading | Moves to the heading in the text | Moves to the heading in the text |

Expanding works alike in both forms. The Right arrow reveals what sits under a doc tab, and the Left arrow hides it again. Those rows are its subtabs and, for the doc tab you're on, its headings. In the list beside the text, headings appear only when the doc tab has two or more.

Escape closes the list that the button opened. In the list beside the text, F2 renames a doc tab if the doc is one you can edit, and Shift+F10 opens a doc tab's menu. On a Mac laptop, that menu shortcut is Fn+Shift+F10.